In a language-school admin tool, the last notification received always overwrites an agent's status. An agent that staff archived and then removed has come back in the list as "archived".

Claude Managed Agents webhooks (beta) don't guarantee delivery in the order events occurred. A `.deleted` event can arrive before the `.archived` event for the same resource, which explains `agent.deleted` followed by `agent.archived`. Sessions have the same trait: `session.status_idled` might arrive before `session.outcome_evaluation_ended` even when the outcome was produced first.

The tool should drive its state from the resource that it fetches with `data.id`, using the event only as a prompt to look. A `.deleted` event is the special case, because no object is left to fetch. The tool treats that event as final and ignores a late `.archived` for the same ID.